The Egnyte MCP server is described in its Claude marketplace listing as a wrapper around Egnyte's public APIs. The same listing says the server enforces three things when AI agents use it to reach Egnyte content: native permissions, compliance rules, and audit logging. These are claims made by the listing about how the server operates.